Writing triggers for a Claude Code plugin agent means splitting the text in two: a brief flat-prose summary of trigger scenarios in `description:`, and the detailed scenarios as prose bullets under "When to invoke" in the body. Those scenarios should include cases where the user asks explicitly and cases where the assistant invokes the agent proactively, should describe the situations the agent responds to, and should leave output format out. These points come from the best-practices summary of plugin-dev's agent triggering guide, `triggering-examples.md`.